**Anthropic's grants came back after I removed them. How?**

*Odd one: I removed Anthropic's IAM grants from our Google Cloud bucket, and the next day they were there again. Our CI applies Terraform on a schedule, if that matters.*

It matters. The Terraform setup file for customer-owned storage in Enterprise Frontier Safeguards (EFS, in beta) recreates Anthropic's grants whenever `terraform apply` runs, so a scheduled job undoes the removal.

Stop every pipeline from applying the file before you remove the grants. Don't do it by deleting the file, because Terraform would then plan to destroy everything left in the state. With pipelines stopped and your Anthropic account team's confirmation that Anthropic no longer uses the bucket, destroy the `google_storage_bucket_iam_member` resources again.